# Worked example: an AWS IAM call refused in Claude Code's Bash sandbox

A developer has Bash sandboxing on in Claude Code and asks Claude to run an `aws` command that calls IAM. The request fails, so she asks Claude why the sandbox network proxy refused it. The proxy's reason reads:

```
For AWS STS and IAM the sandbox signs only GetCallerIdentity, because other calls can return credentials it cannot mask
```

**What it means.** Among STS and IAM calls, the sandbox signs `GetCallerIdentity` alone. Other calls can return credentials that the sandbox has no way to mask.

**First edit.** To permit other STS and IAM calls, she finds the `sandbox.credentials.envVars` entry for her access key ID and adds the IAM host named in the message to that entry's `injectHosts` list.

**Second edit.** An `injectHosts` list replaces the default, which is every allowed host. With only the IAM host listed, the other hosts her access key needs would be left out, so she adds `*.amazonaws.com` too.

**Where she saves it.** Her organization requires Bash sandboxing, and under that requirement Claude Code can ignore changes saved in a project's `.claude` settings files. She makes both edits in `~/.claude/settings.json`.

**When this would not be hers to fix.** Had managed settings masked the access key ID, an admin would need to add the host. The same goes for any setting that managed settings lock.